**`cache_control` in the `tools` array**

Placing `"cache_control": {"type": "ephemeral"}` on the last tool in a Claude Messages API `tools` array caches the tool definitions. The field sits beside `name`, `description` and `input_schema`. Every tool up to and including the marked one is cached as a single prefix, so in this request body both `get_weather` and `get_time` are covered.

```json
{
  "model": "claude-opus-5-6",
  "max_tokens": 1024,
  "tools": [
    {
      "name": "get_weather",
      "description": "Get the current weather in a given location",
      "input_schema": {
        "type": "object",
        "properties": { "location": { "type": "string" } },
        "required": ["location"]
      }
    },
    {
      "name": "get_time",
      "description": "Get the current time in a given time zone",
      "input_schema": {
        "type": "object",
        "properties": { "timezone": { "type": "string" } },
        "required": ["timezone"]
      },
      "cache_control": { "type": "ephemeral" }
    }
  ],
  "messages": [{ "role": "user", "content": "What is the weather and time in New York?" }]
}
```